"Meeting Links vs Embedding (REST `join_url` vs Meeting SDK)", a guide in the partner-built Zoom plugin for Claude, lists this among its common mistakes: expecting an API endpoint to "join a user to a meeting". The two approaches it does offer are `join_url`, the meeting link that sends a user to the Zoom client or Zoom web client, and the Meeting SDK, which embeds a meeting inside an app.